A small firm sues for some clients and defends others. One of its lawyers opens a tagged timeline and needs to know whose point of view the highlights reflect.

The chronology skill in the litigation-legal plugin, published in Anthropic's anthropics/claude-for-legal repository, takes that framing from `## Side` in the practice profile, or from the per-matter posture when a matter overrides the default. If the side is "both" or "varies", the skill asks the user, for each chronology, which side's framing to apply. The underlying timeline is side-neutral, and only the significance read changes.

The answer appears at the top of the output:

```
Significance tags applied from [plaintiff / defense] perspective.
```

For a Statement of Facts variant, the skill uses the side default unless the user specifies otherwise.